The description in a Claude tool's JSON Schema (the specification that presents a tool function to Claude) should cover three things: what the tool does, when to use it, and what it returns. Aim for 3 to 4 sentences. The Claude with Amazon Bedrock course also recommends giving the parameters detailed descriptions of their own within the schema.